`workflow_run.status_ended` is still sent when a dynamic workflow run in Claude Managed Agents (beta) ends after a `user.interrupt`. What might be missing is the agent's turn on the ending notice, the turn in which it responds to the run having finished. A client in that position can send a `user.message`, or it can read the run's `result` itself.